**We have a brand-new Claude for Government tenant and I'm staring at the admin portal with no idea where to begin. Is there some kind of guided setup?**

Yes, the tenant admin portal includes a setup wizard that takes a tenant administrator through setting up a new tenant step by step. To open it, look above the navigation for the **Resume setup** banner and follow it. That banner keeps appearing until your tenant, meaning your agency's overall deployment, is fully set up, so it is also your way back to the wizard while setup remains unfinished. During this first setup, add at least one more tenant administrator on the **Admins** page so that tenant-level access doesn't rest with you alone.